The visualization exercise in lesson 33 of AI Fluency for Scientists (beta), on Claude Academy, runs in a single Claude chat:

1. Download an open dataset and attach the file.
2. Send "Tell me in two lines what is in this file."
3. Ask Claude for three visualization ideas.
4. Send "Build idea number [the number of the idea you picked]."
5. Check the figure against the data and ask Claude to fix any faults.
6. Ask Claude to make the figure more interactive.